Fifteen minutes after opening a pull request for a weather app, Chloé sees no automated check on it. A teammate's change in another repository was picked up within a few minutes.

With an automatic trigger, Code Review for Claude Code (Team and Enterprise plans, not with zero data retention enabled) adds a check run named **Claude Code Review**. When it's absent, Chloé and her admin confirm four things:

1. The repository is listed and enabled in admin settings.
2. The review trigger isn't Manual. If it is, someone must comment "@claude review" on the PR to start a review.
3. The PR isn't a draft, because Code Review doesn't run on draft PRs.
4. The Claude GitHub App still has access to the repository in the GitHub organization's settings.